**Q: A colleague posted a bug report in Slack. Do I have to copy the whole thing into a new message for Claude to work on it?**

No retyping is needed. With Claude Tag in Slack, you turn an existing message, such as a bug report or a request, into a task by forwarding it to a channel Claude is in. Claude reads the forwarded message itself.

Use the message you attach when forwarding for two things: name the deliverable, and say what Claude should do if that deliverable isn't possible. For example:

```text
@Claude investigate this. If it's something we can fix, open a draft PR; if not, post who owns it and why it's theirs.
```